Ines builds inventory software and uses the Claude Code CLI through Microsoft Foundry. She points it at a deployment of a newer Opus version, and the API rejects every request:

```
The requested model is not available from any serving location permitted for this request
```

She retries several times and gets the same rejection.

The remedy is to switch to a deployment of an earlier model version. A deployment is a Claude model created under a name in the Foundry resource, and Ines makes the switch in the place where she set the model or pinned it. She had pinned hers with `ANTHROPIC_DEFAULT_OPUS_MODEL`, so that variable is what she edits. Her resource still has a deployment named `claude-opus-4-8`, an earlier version than the rejected one:

```bash
export ANTHROPIC_DEFAULT_OPUS_MODEL='claude-opus-4-8'
```

Had she set the model somewhere else, she would change it there.